**Claude says it has no connection for a tool our team uses daily. Is there something I can switch on myself in the Slack channel?**

Adding a connection to the channel is an admin's job. When Claude Tag (Claude in Slack) reports no connection for a tool or service, the likely cause is that this channel hasn't been given one. Ask your admin, meaning whoever manages your organization's Claude account at claude.ai and often not your Slack administrator, to add a connection for this channel. Once that's done, ask Claude to use the service by name or start a new thread, which picks up the connection on its own.